**Worked example: timing a Claude gift around an iOS subscription**

*Situation.* Back when Claude gift subscriptions could still be purchased, Marco bought one for his cousin Lena. Gifts at that time could be delivered in one of two ways, by email or as a shareable link. Marco chose the link, which meant that he received it himself and could share it however he wished, whether in a card, by text message, or in person. He put it in a birthday card and gave it to Lena 30 days after buying it.

Lena already pays for Claude through an iOS subscription, which ends 90 days after her birthday. When can she redeem the gift?

*Earliest point.* A recipient with an active mobile subscription, on iOS or on Android, has to wait until that subscription ends before redeeming. Counting from Marco's purchase as day 0, the birthday is day 30 and the iOS subscription ends on day 120 (30 + 90). Lena can't redeem before then.

*Expiry.* Previously purchased Claude gifts expire 365 days after the purchase date. The reference point is Marco's purchase, day 0, and not the day Lena opened the card. On her birthday, 335 days remained, and on day 120, 245 days remain (365 − 120).

*Action.* Once her iOS subscription has ended, and before the gift expires on day 365, Lena redeems it on the web at claude.ai/gift/redeem.